Stop, start, stop, start: four events in that rhythm show that a second model has taken over partway through a Claude API stream, under the server-side fallback beta that retries refusals on another model. First the open block gets its `content_block_stop`. A marker block then receives a `content_block_start` and its own `content_block_stop`, and no delta events come between them. Finally a `content_block_start` begins a fresh, empty `text` block. The marker in the middle has the type `fallback`.